**The batch file sees quotes around its values**

Stefan wrote a `.cmd` script that fetches inference tokens for Claude Desktop on 3P on his firm's Windows PCs. It checks whether its second argument equals `production`, and the check fails even though the configuration lists `["--environment", "production"]`.

His script is a credential helper, and those arguments come from `inferenceCredentialHelperArgs`. On Windows, a `.cmd` or `.bat` helper receives each argument wrapped in double quotes, so the script actually gets `"production"`. Reading the values with `%~1`, `%~2`, and so on removes the quotes:

```bat
@echo off
set CORP_ENV=%~2
```

Here `CORP_ENV` is Stefan's own variable, and it now holds `production`. The wrapping applies only to those two script types. A `.ps1` helper, a `.exe` helper, and helpers on macOS and Linux receive each value as written.